`AllStreaming`, called with a context on the beta streaming tool runner of the Claude API Go SDK, drives the outer of two range loops. Each outer iteration gives `events` and an `err`. An inner loop ranges over `events` and gives a single `event` with its own `err`. Both error values are checked. The runner itself, which builds messages and runs tool calls, comes from `client.Beta.Messages.NewToolRunnerStreaming`.

```go
for events, err := range runner.AllStreaming(ctx) {
    if err != nil { log.Fatal(err) }
    for event, err := range events {
        if err != nil { log.Fatal(err) }
        fmt.Print(event.Delta.Text)
    }
}
```